**Finding never-invoked skills and idle plugins in Claude Code**

Skills that are listed to Claude but have never been invoked, and plugins that have gone unused recently, can both be found in one place in Claude Code. That place is the report from `/skill-doctor`, available in v2.1.252 or later, which also tells you where each flagged skill can be turned off. Don't expect it to account for every skill in the session. Bundled skills and enterprise skills fall outside its scope, so they're left out of the results.